PHP code that throws on `$message->content[0]->text` after a Claude API call may have assumed that the reply opens with text. With extended thinking enabled, a `ThinkingBlock` can come first, and the unchecked `->text` access fails on it. The Anthropic PHP SDK returns mixed block types (`TextBlock`, `ToolUseBlock`, `ThinkingBlock`) in the `$message->content` array, so each block's type needs checking:

```php
foreach ($message->content as $block) {
    if ($block->type === 'text') {
        echo $block->text;
    }
}
```